The Rocket Lawyer plugin for Claude lets users book time directly with Rocket Lawyer's network of attorneys without leaving the chat. Its Claude marketplace listing says that booking is available "Whichever route you take", which covers the two starting points it describes: telling Claude about a legal question, or uploading a contract for Claude to review for anything that looks risky.